Can a pre-warm still cut first-request latency for an app that uses extended thinking on the Claude API? The answer has to be measured. Such traffic sets `thinking.type: "enabled"`, available only on Claude 4.6 and earlier models and Claude Mythos Preview, and a `max_tokens: 0` pre-warm rejects that setting. The outcome then turns on where in the prompt the model renders its thinking configuration, a detail that is not documented model by model. Send the pre-warm, then the first real request, and look at that request's `cache_read_input_tokens`.